Signing in to a hosted Model Context Protocol (MCP) server through OAuth can go wrong in Claude Code in two ways: the sign-in fails, or the browser never opens. For a browser that stays closed, the terminal displays a URL that you can copy and open yourself. For a failed attempt, start over without leaving the session by running `/mcp`, picking the server, and choosing `Authenticate` once more.